Tom renovates kitchens, and a property manager has sent him a short agreement. He finds nothing harsh in it, and he assumes that a contract that says little can do him little harm.

Anthropic's Small Business plugin takes a different view in the gotchas file of its contract-review skill. According to that file, for small and medium businesses the absence of standard protections is often more dangerous than an unfavorable clause. It names three such protections: a liability cap, a change order process, and a consequential damages waiver.

The reason it gives is that silence in a contract does not leave a matter open. The default legal position fills the gap, usually in the counterparty's favor, which here means the property manager's. Tom's question for the agreement is therefore which of those standard protections it leaves out, in addition to what its written clauses say.